# Decision guide: Claude Enterprise or Claude Desktop on 3P?

An organization on Claude Enterprise uses models that Anthropic hosts, with conversation history that Anthropic stores. Claude Desktop on 3P (Claude Desktop on a third-party provider) instead routes all inference, prompts and responses included, through Amazon Bedrock, Google Cloud's Agent Platform (formerly Vertex AI), Microsoft Foundry, or the organization's own LLM gateway. These questions show where the two differ.

**Do people need Claude on a phone or in a browser?** Claude Desktop on 3P offers neither a mobile app nor the claude.ai web app. It runs only as the desktop app on macOS and Windows, with Linux in beta.

**Do people share chats or projects with colleagues?** Users of Claude Desktop on 3P can't share either one with each other.

**How should usage be paid for?** With Claude Desktop on 3P, the bill comes from the cloud provider and covers the tokens used. Seat licenses don't exist in this setup.

**Who handles conversation data?** The answer depends on the provider:

| Provider | Who processes conversation data |
|---|---|
| Amazon Bedrock or Google Cloud | The cloud provider, in the region or routing option the organization selects. The app doesn't send user data, prompts, or completions to Anthropic. |
| Microsoft Foundry | Anthropic operates the Claude models as an independent processor for Microsoft. |

Certain models carry extra data retention and data sharing requirements of their own, so the model choice matters as well as the provider choice.